# Timeline: The Closing Stages of a Plugin Customization

Anthropic's knowledge-work-plugins repository includes the cowork-plugin-customizer skill, which tells Claude how to fit a plugin to an organization's tools. This is the sequence it sets once the todo items have been resolved.

**First, MCPs are found for each tool.** In Phase 4, every tool identified or changed gets a registry search with `search_mcp_registry(keywords=[...])`, using either the tool's name, if known, or category keywords from `references/mcp-servers.md`. A tool that is not yet connected is offered through `suggest_connectors(directoryUuids=["chosen-uuid"])`, and the user completes the authentication. Claude then updates the plugin's MCP config file.

**Meanwhile, results are saved for later.** The skill has Claude gather the MCP outcomes rather than report each one as it arrives during Phase 4.

**Next, the plugin is packaged.** With all customizations applied, the plugin directory is zipped into a `.plugin` file, leaving out `setup/`, which has no further use:

```bash
cd /path/to/plugin && zip -r /tmp/plugin-name.plugin . -x "setup/*" && cp /tmp/plugin-name.plugin /path/to/outputs/plugin-name.plugin
```

**Then the file is presented.** The skill says a file presented with the `.plugin` extension appears as a rich preview. The user can browse the plugin's files there, accept the customization with a button, and so install it directly.

**After customization, the summary is given.** Claude reports what it learned, grouped by origin, for instance Slack searches, document searches and the user's own answers. The saved MCP results appear here together: those connected during setup, and those the user should still connect, along with instructions.